**Work log: a plugin host moves to Claude Mythos 5.2 (hypothetical)**

**Monday.** The host sends `thinking` blocks back to the Claude API every turn. Claude Mythos 5.2 has preserved thinking, so each block's `signature` covers the `tools` set along with `system` and prior messages. Found two tool-related edits: one plugin changes a tool's definition but keeps its name, and one connector re-lists its tools mid-session.

**Tuesday.** Neither edit has a natural append-only form unless we use the `inline-tools-2026-09-15` beta. Renaming the tool and withdrawing the old one is possible but rarely worth the effort. Checked that the beta is available on our platform and adopted it as a scheme to measure.

**Wednesday.** A third fix, to a reminder that we inject and later strip, alters model behavior and is not a safety fix, so it needs an eval. We have none. Froze 24 real conversations from the capture, inside the 20-30 range for a minimal set.

**Thursday.** Chose the judge by cost. Golden outputs to diff against and an automated checker were both more work for open-ended replies, so a short rubric scores each conversation. The runner replays one configuration and reports pass rate alongside break share, the fraction of conversations that lost reasoning. All three arms were approved as a single budget.

**Friday.** The replayed slice shows zero new drops for each cause we fixed, which is the precondition for the final step. Opened the production `prefix_mismatch_behavior` change as its own diff, after all the others, and requested explicit approval.